**I'm converting all our slow custom tools to Claude API async tools. Is there any kind of result that can't be delivered late?**

One kind: results that contain `tool_reference` blocks. Neither a running result (the first answer, with `"status": "running"`) nor a late result (the output sent afterward) can include them. For a call that returns those blocks, let the tool finish, then send them in one final result as the call's first result. Nothing in a tool's definition marks it as async, so your loop makes this choice for each call. Apart from `tool_reference`, the `content` of running and late results follows the same rules as any other `tool_result` block.